To run custom code before Claude Code calls a tool, after it asks for permission, or in place of how it draws part of the screen, a user adds a small TypeScript function that hooks into that action. Anthropic calls these functions mods. Three timings are available to them: before what Claude Code does, after it, or instead of it.